`cost_usd` and `latency_s` are the performance fields that track cost and latency in an eval hill-climb on a Claude-powered app. A cost goal requires `cost_usd` in the `perf_fields` of `_state.json`, the loop's state file, and a latency goal requires `latency_s` there. The requirement holds whether or not the field was picked as a display column when the eval was built: the goal forces the column.